Turning a plain-language description into working software, complete with backend, database, user logins and analytics, is the job of Base44. The platform's aim is to make app creation accessible to people without coding skills. Wix now counts Base44 as part of its business, and the platform's use of Claude is the subject of one of Anthropic's Claude Platform customer case studies.